**Q: Our Linux meeting bot drops out of Zoom calls, reconnects a few times, and then just quits. What should I tune or check?**

The Zoom plugin's Meeting SDK Bot (Linux) guide, in anthropics/knowledge-work-plugins, covers this symptom with two settings and two checks.

Raise `reconnect_max_attempts`, the number of reconnection attempts at which the bot gives up. The guide's example is 5 instead of 3. If the network is slow, also raise `reconnect_base_delay_ms`, the base delay for the bot's backoff:

```cpp
int delay_ms = config.reconnect_base_delay_ms
               * (1 << (reconnectionAttempt - 1));
```

Beyond configuration, check the network stability of the server that runs the bot. Monitor its CPU and memory usage as well, because the guide notes that insufficient resources can cause disconnects.